The `predefined_agents` lists in a `multiagent` configuration come with an inference geo rule in Claude Managed Agents (beta). The `multiagent` field lets an agent hand work to other agents, and its `subagents` and `workflows` settings each hold such a list (`predefinedAgents` in Java and PHP, `PredefinedAgents` in C# and Go). The rule covers the agent itself and every agent in both lists. Either all of them pin the same `inference_geo` in their `model` objects, or none of them has a pin.